Tomas drives Claude Code from an Agent SDK program that calls `interrupt()` when a job runs too long. In his log, those stops are attributed to a user even though no person touched anything.

That matches how the `Interrupt` hook event labels its `source` field. This event, which requires Claude Code v2.1.335 or later, runs when an interrupt ends Claude's turn in the main conversation, and `source` takes three values:

- `user`: a person stops the turn, or the request doesn't say who sent it, as with an Agent SDK `interrupt()` call.
- `session`: Claude in another session stops the turn.
- `system`: a hook, plugin, permission check, or service stops the turn, such as a PermissionRequest hook that sets `interrupt` to `true`.

His program's calls therefore count as `user`, and a hook with `"matcher": "user"` will catch them together with stops made by people.